A "judge", in the Claude Code Migration Kit, is a single harness that evaluates the original code and the port on equal terms. Until it exists the migration has no exit condition; with it, "are we done?" has a mechanical answer instead of a feeling. The kit's 00b judge-setup prompt puts it this way: "The original code is the executable spec; the judge is how you query it." It says to build the judge early, while the old code still runs and nothing has been translated to bias the work.